**Q: A friend told me the hands-on sessions at Code with Claude: Extended San Francisco were based on Anthropic's own internal training. True? And what did they teach?**

Your friend has it right, according to Anthropic's description. The workshops at the May 7, 2026 event were described as the same hands-on sessions Anthropic uses to train its own technical staff, adapted for attendees. The announced sequence had attendees ship their first managed agent, give it memory, write evals (evaluations) that move the score, and compose multi-agent systems. The final step was to put it all to the test in a live agent battle.